**Q: Who handles fallback when Claude runs in Amazon Bedrock, the server or my app? I thought it was one request parameter.**

On Bedrock's `bedrock-mantle` endpoint, it's your app. The parameter you're thinking of is `fallbacks`, which provides server-side fallback, and that feature isn't supported by Claude in Amazon Bedrock.

The replacement is the client-side fallback pattern, in which the fallback is handled on the client side instead of by the server. If you share request-building code between the Claude API and `bedrock-mantle`, don't rely on `fallbacks` in the Bedrock path, and implement the client-side pattern there.